Before onboarding a team, Fatima used to count heads in the staff directory and compare the number by hand with the Claude seats her water utility had left. She is now about to assign a directory group of 40 inspectors to a seat tier.

Claude for Government makes that comparison at the moment of mapping. Release 2026.12.02.1 added a warning on the **Group mappings** page, where an administrator maps a group to a seat tier. The warning appears when the chosen tier has fewer free seats than the group has members. Fatima maps the inspectors to a tier with 25 free seats, and the page warns her, because 25 is less than 40. She learns of the shortfall while still on the page, and she can pick a tier with more room or sort out the seat count first.